While planning a two-arm trial, a clinical data manager foresees two problems: some baseline variables used in the models may be blank, and more people may quit one arm than the other.

Anthropic's clinical-trial-protocol skill, in the anthropics/life-sciences repository, addresses both in its missing-data guidance. Missing covariates are handled by complete case analysis if there are few of them, or by multiple imputation.

For dropouts, the protocol compares time to discontinuation using KM and log-rank methods and tabulates the reasons for leaving. It then assesses whether differential dropout, meaning unequal loss between arms, suggests informative missingness.

The reporting has five parts: a description of the patterns, the n (%) missing, the reasons by arm, the sensitivity analysis results, and the impact on conclusions. He can plan his tables around that list.